An administrator who wants an LLM gateway to know which person made each Claude Desktop request, without distributing one API key to everybody, can have users authenticate with their existing work accounts. Each person completes a browser sign-in through an OIDC provider such as Okta or Microsoft Entra ID. The app then sends a token specific to that person on all of its requests, and the gateway verifies the token to establish identity. This arrangement is gateway single sign-on for Claude Desktop.